**Claude Tag + Firestore client library: gRPC calls refused. Why?**

A Google Cloud connection in Claude Tag refuses gRPC calls while **Block requests that mint new credentials** is selected, and that checkbox is selected by default in the **Connect a Google Cloud identity** dialog. You don't have to clear it. Tell Claude in the custom instructions to use the REST transport of the client library instead. The same applies to libraries such as Spanner, Bigtable, and Pub/Sub. An instruction could read:

```text
When you use the Firestore client library, use its REST transport, not gRPC.
```

The refusal of gRPC comes with the checkbox, whose main purpose is to refuse calls to Google endpoints recognized as creating keys, tokens, or other credentials.